**How AI Fluency for Scientists (beta) is organized**

The Claude Academy course AI Fluency for Scientists (beta) moves through six sections, from planning to measurement.

The opening section, *Lay the groundwork*, comes before any work is handed over. It asks scientists to plan how they will collaborate with an AI and to set rules for which data they feel comfortable sharing with it.

*Give AI the context and goals it needs* addresses a common weakness: without context about a person's work, AIs tend to answer generically. Learners supply their research, methods and goals, and they make that context persist between sessions.

Third is *Build good habits for working with AI*, which teaches seven habits that apply to any task and any AI tool.

*Learn to work agentically* draws a contrast with chat. In a chat the scientist directs every step, so time is saved only while the scientist is present. Working agentically means handing over a whole workflow. This section produces a tested skill that does part of the learner's work the way the learner would, along with an agent that reports on the field every week.

The fifth section, *Find the edge of Claude's evolving capabilities*, encourages an experimental mindset.

*Set benchmarks for the progress that matters to you* closes the course. New models arrive often, and their public scores say little about one scientist's work. A personal, repeatable benchmark shows within minutes whether a new model is better at that scientist's tasks. Learners also decide in advance what they will do when a model is better.